**Can I tell from a Managed Agents session on Bedrock which S3 location is attached to it?**

Check the `resources` array. In the example response of the beta Get Session (Amazon Bedrock) endpoint, it contains one resource of type `s3_mount`:

```json
{
  "id": "sesrsc_011CZkZB2nPq8yVxKdE4wQ1b",
  "created_at": "2026-03-15T10:00:00Z",
  "description": "The finished claim report",
  "instructions": null,
  "is_output": true,
  "mount_as": "read_write",
  "mount_path": "/mnt/outputs",
  "region": "us-east-1",
  "s3_uri": "s3://acme-agents/outputs/sesn_011CZkZAtmR3yMPDzynEDxu7/",
  "type": "s3_mount",
  "updated_at": "2026-03-15T10:00:00Z"
}
```

The S3 address is in `s3_uri`, with `region` next to it. This example mounts it at `/mnt/outputs`, with `mount_as` set to `read_write` and `is_output` set to `true`. The resource's `id` begins with `sesrsc_`, and the entry also carries `description`, `instructions` and two timestamps.